A sales manager whose company uses Claude Desktop on third-party (3P) wants to continue a chat from her phone on the train, talk to Claude aloud, and pass a conversation to a colleague. She asks when those options will arrive.

They belong to Claude Enterprise, and the gap is lasting. Claude Desktop on 3P is the deployment mode that routes inference through a provider the organization configures, and its local and third-party architecture leaves Anthropic technically unable to add them. Claude Enterprise has mobile and claude.ai web access, sessions in Anthropic's cloud, sharing between users, voice mode and Claude Tag, and 3P has none of those. Claude Security is a partial case: Claude Enterprise includes it, while 3P offers it only as a plugin in the Code tab. A team that depends on phone access, voice or sharing needs Claude Enterprise.